Victor has inherited a fitness-coaching chat app built on the Anthropic API. When something goes wrong, his habit is to change settings at random until the problem disappears.

Learning the request lifecycle gives him a method. A request passes from the app to his server, on to the Anthropic API, through model processing, back to the server and back to the app. Knowing this flow helps in four ways:

- **Security:** he can design an architecture that protects the API key by keeping it on the server and out of client code.
- **Limits:** he can set max tokens, the cap on generated text, to suit workout plans.
- **Logic:** his code can handle different stop reasons, which state why generation ended.
- **Debugging:** he can work out where in the pipeline an issue might occur.

The next time a reply is missing, Victor checks each phase in order.